Two things go into a later batch to pick up certain `pause_turn` results from the Claude API: the paused content and the result's resumption token. `pause_turn` is the stop reason returned when the server-side loop that executes server tools, such as web search, stops at its per-turn iteration limit. The token-based procedure applies under one condition, namely that the original batch request turned on the beta feature called Resumable Messages.